**Half of our org calls the Claude API directly and the other half goes through AWS. Can both groups run the ready-made Managed Agents workers, and is one side further along?**

Both groups can, provided the AWS group is on Claude Platform on AWS. Prebuilt self-hosted workers for Claude Managed Agents, the processes you run to claim sessions from a queue and execute their tool calls, are available on two platforms: the Claude API and Claude Platform on AWS. Their status is the same on each, which is beta. The supporting API is Managed Agents, which lists support for all models and requires the `managed-agents-2026-04-01` beta header.